**What hooks do in Claude Code**

Hooks are deterministic code that Claude Code runs at fixed points in its agentic loop, such as before a tool call or at the end of a turn. They turn a rule that Claude usually follows into one it always follows, unlike an instruction in a CLAUDE.md file, which is a request and not a guarantee. Writing and registering a hook takes some effort up front. That effort pays back when the hook catches something on a run nobody is watching.